`sub`, `oid`, `aud`, `tid` and `azp` identify the parties in the v2.0 token that Microsoft Entra returns from the AKS `client_credentials` exchange under Entra Workload Identity for the Claude API. `sub` and `oid` hold the managed identity's object ID, `aud` the audience app registration's client ID, `tid` the tenant ID, and `azp` the managed identity's client ID (equal to `AZURE_CLIENT_ID`). Managed identity tokens share this claim shape.

```json
{
  "iss": "https://login.microsoftonline.com/<TENANT_ID>/v2.0",
  "sub": "9f8e7d6c-1a2b-3c4d-5e6f-...",
  "aud": "<APP_ID>",
  "oid": "9f8e7d6c-1a2b-3c4d-5e6f-...",
  "tid": "<TENANT_ID>",
  "azp": "<IDENTITY_CLIENT_ID>",
  "ver": "2.0",
  "exp": 1775527120
}
```